**Q: My understanding was that people join the Claude Console first and get a role afterwards. So I just send the invite and sort out roles once they accept, right?**

The role is actually part of the invitation. When an Admin invites new users to a Claude Console organization, the Admin selects their role from a drop-down before clicking "Send Invites."

The order on the Members page (platform.claude.com/settings/members) is: click "+ Invite", enter the email addresses, select the role for the new users from the drop-down, then click "Send Invites." Decide which role the people you're inviting should have before you start. Only organization Admins can send these invitations, and the Claude Help Center article "Claude Console roles and permissions" is the place to read about roles.